"Both slots are taken, but one is long dead, so it shouldn't matter," a flower delivery developer tells a colleague. It does matter. A Claude Enterprise MCP tunnel has a limit of two certificate authorities (CAs), a replacement needs room for one more, and an expired certificate that hasn't been revoked still counts.

When **Certificates** on the tunnel's page in claude.ai lists two that aren't revoked, the team takes the first case that matches:

1. A replacement is partway done, and setup didn't stop at the two-certificate limit: continue it with the old fingerprint from the records, and make no room.
2. Two clusters or first hosts each use one of the CAs: remove one install.
3. Anything else: revoke an unused certificate.

The florist has one cluster and no unfinished replacement, so the third case applies.